**A chat thread: getting one engineer ready to call Claude through Google Cloud**

Marco is setting up local development against Claude Models on Google Cloud (Anthropic managed), the Claude API run by Anthropic and reached through a Google Cloud project. Priya administers that project.

**Marco:** What does my account need before it can send a message?

**Priya:** Two things. Whichever identity makes the calls must hold the IAM role `roles/claude.user` on the project, and it must have Application Default Credentials. On your laptop, that identity is your own Google account.

**Marco:** Can I grant myself the role?

**Priya:** Only if you're allowed to change the project's IAM policy. You are, so run this with our project ID and your Google account's email address in place of the samples:

```bash
gcloud projects add-iam-policy-binding my-project-id \
  --member="user:you@example.com" \
  --role="roles/claude.user"
```

**Marco:** I've forgotten which project gcloud points at on this machine.

**Priya:** `gcloud config get-value project` prints it.

**Marco:** Granted. I also need a workspace ID, but the Claude Console won't open for me.

**Priya:** That's expected. Among the three predefined roles, only `roles/claude.admin` opens the Claude Console. Anyone in your position asks a person who can open it to send the ID. I'll copy it from **Settings > Workspaces**. It starts with `wrkspc_`.

**Marco:** Got it. Where do I put the two IDs?

**Priya:** In environment variables. The SDK client, which is in beta, reads them, and so does the `ant` CLI:

```bash
export ANTHROPIC_GOOGLE_CLOUD_PROJECT="my-project-id"
export ANTHROPIC_GOOGLE_CLOUD_WORKSPACE_ID="wrkspc_01AbCdEf23GhIj"
```